When a job does not need the web, a Claude Managed Agents agent (beta `managed-agents-2026-04-01`) can be created with both of its web tools off. This takes two per-tool entries, because the built-in `agent_toolset_20260401` toolset treats the web tools individually. In that toolset's `configs` array, include `{ "name": "web_search", "enabled": false }` and also `{ "name": "web_fetch", "enabled": false }`. One entry covers `web_search`, and the other covers `web_fetch`.